**Q: How do I point LlamaIndex at Claude, and what model string should I pass for Opus 5.5?**

Import the `Anthropic` class from LlamaIndex's Anthropic integration and pass `claude-opus-5-5` as the model. The Claude Cookbook's LlamaIndex ReAct agent tutorial (March 2024) does it like this in Python:

```python
from llama_index.llms.anthropic import Anthropic

llm = Anthropic(model="claude-opus-5-5")
```

The identifier `claude-opus-5-5` selects Claude Opus 5.5. The class comes from the `llama-index-llms-anthropic` package, and the tutorial sets the `ANTHROPIC_API_KEY` environment variable beforehand. The resulting `llm` object is then assigned to `Settings.llm` and handed to the agent as `llm=llm` in `ReActAgent.from_tools`.